**I've sat through enough AI webinars that left me with nothing but notes. Does the Claude Academy course for scientists leave me with anything I can use in the lab afterwards?**

Yes. Over the course of AI Fluency for Scientists (beta), you build three things. One is a workspace where Claude already knows your research, so you stop explaining it. Another is an agent that finds the new papers in your field and reports to you every week. The third is a benchmark made of five tasks, which shows whether a new model is better at your work.